Bond Relative Value is a Fixed Income & Rates workflow in the LSEG plugin for Claude. It begins by pricing a bond. It then decomposes the bond's spread into three parts: G-spread (the spread over government bonds), credit spread and residual. Finally it stress tests the bond across rate scenarios, with the aim of determining whether the bond is rich or cheap, meaning priced high or low relative to its value.